**Setting both byte caps to -1 should remove all truncation from a Compliance API local session transcript, including long pasted prompts, correct?**

No. On this Claude Enterprise endpoint, `tool_use_input_max_bytes` and `tool_result_max_bytes` apply only to tool blocks, and `-1` means the server maximum of about 1 MiB, not unlimited. A `text` block, which has the fields `text` and `truncated`, is always capped at roughly 1 MiB. No parameter raises that bound, and a block that hits it carries `"truncated": true`.

A tool string cut by either cap ends on a character boundary and has a notice appended inside the string, such as `…[truncated; pass tool_result_max_bytes=-1 for the server max]`. Its block is also flagged `"truncated": true`.